**Filing a chat that started in the wrong place**

Rafael, who owns a small bakery, had a long conversation with Claude about holiday pricing before remembering that he has a project for the bakery. He started copying messages into a new chat by hand.

Claude can move an existing standalone chat into a project. Rafael clicks the dropdown arrow beside the chat's name and chooses "Add to project." A **Move chat** modal appears, where he browses or searches for the bakery project and clicks it to complete the move.

That same dropdown menu within the chat also removes a chat from a project or moves it to a different project, so a wrong choice is easy to correct. Context is not shared across a project's chats unless it is added to the project knowledge base, so Rafael also uploads his final prices there.